**Q: `/model default` in Claude Code says my organization's managed settings block it in "deniedModels". What now?**

The Default option resolves to a specific model, and your organization's managed deny list, `deniedModels`, blocks that model. The full message looks like this:

```text
Can't switch to the default model: your organization's managed settings block it (claude-opus-4-6) in "deniedModels", and none of the models they allow can be used as the default instead. Ask your administrator to update "deniedModels" or "availableModels".
```

Claude Code refused the switch, so your session stays on its current model. To change models yourself, run `/model` and select one your organization allows by name instead of choosing Default. The other route is to ask your administrator to update `deniedModels` or the `availableModels` allowlist, as the message suggests.